**Q: I've always set up Claude API compaction to fire at a token count. A teammate says there is an on-demand version. Which one should we use?**

Prefer on-demand compaction where your platform offers it. Compaction is the Claude API's server-side summarize-and-continue edit, and it comes in a token-threshold form and an on-demand form. Anthropic's docs favor the on-demand form over the threshold one when it is available. Availability is the condition to check: the Compaction documentation page gives the current status and supported platforms, so confirm yours there before switching. In either form, compaction pays only in sessions long enough to need it. On the short run measured for the platform docs, it saved nothing.